`/triage` is a slash command in Anthropic's Customer Support plugin. It categorizes, prioritizes and routes a support ticket or customer issue, and its output consists of structured categorization, a priority assessment and routing recommendations. The plugin's README illustrates it with this input:

```
/triage Customer says their dashboard has been showing a blank
     page since this morning — they're on the Enterprise plan
```

In that illustration the issue is given the category Bug and the priority P2, and Tier 2 Support is the recommended route.